**My Google Cloud credentials keep expiring while I use Claude Code with Google Cloud's Agent Platform, and each time I have to go refresh them by hand. Can Claude Code handle that?**

It can run a refresh command that you supply. Put a shell command line in the `gcpAuthRefresh` setting:

```json
{
  "gcpAuthRefresh": "gcloud auth application-default login"
}
```

Claude Code runs that command when it finds that your Application Default Credentials have expired or can't be loaded. This applies to Google Cloud providers, Agent Platform being one of them. The value is a string, and it works in any settings file: user, project, local or managed. You have been refreshing manually because the key is unset by default, which leaves the job to you.